Trademark classes depend on what is actually being offered, and a label such as "platform" or "AI tool" is too vague to settle them. What helps is the thing a customer really sees, whether that is a consumer mobile app, an enterprise API, a physical product or a service. For that reason Claude follows up a vague goods description exactly one time, asking for the concrete offering, when it runs intake under the `/ip-legal:clearance` skill from Anthropic's claude-for-legal GitHub repository.